Archiving a workspace can cut off customer-billed calls to Claude all at once. With Claude Platform Linked billing (beta), requests sent with a customer's OAuth access token run in one specific workspace, and archiving that workspace revokes all of the tokens in it. The workspace in question is the one that you set as your app's default.